**Group configurations in Claude Code server-managed settings**

Group configurations let an organization on an Enterprise plan give each group of members its own Claude Code server-managed settings in place of a single organization-wide configuration. They aren't available yet to organizations that have HIPAA enabled. A group has to exist before it can get a configuration, and it can come from either of two places: an identity provider that syncs it through SCIM, or the admin console, where it is managed as a custom group.